I've run Snapchat campaigns for a few years and I'm looking at the Snapchat Ads by Markifact plugin for Claude. My guess is that it only handles simple image ads and I'd still be building everything else by hand. Have I got that right?

No, the listing describes more than image ads. Markifact says its Snapchat Ads MCP, which the plugin uses, builds campaigns and ad squads along with four kinds of ad: image, video, story and collection. Video, story and collection ads are therefore within what it is described as building. One condition applies to all of them, according to Markifact: every change waits for the user's approval, whether that change is a new campaign, an ad squad or an ad.